A librarian hears from a friend that Claude can link to apps like Audible and Uber. He doesn't know whether his plan includes that, whether it works on his phone, or where to see what else is offered.

The feature is called connectors: each one gives Claude access to a service on the user's behalf. As of Anthropic's announcement on April 23, 2026, connectors were available on all Claude plans, so his choice of plan did not shut him out. Mobile was in beta on that date, which means he could use connectors on his phone with the understanding that the mobile version carried a beta label. The full list of connectors is at claude.ai/directory/connectors, where he can look for the apps he already uses.